To deploy Anthropic's contract-renewal agent as a Claude Managed Agent, a team sets an API key and two MCP endpoints, one for Ironclad and one for Google Drive, and then runs the deploy script with the agent's slug:

```bash
export ANTHROPIC_API_KEY=sk-ant-...
export IRONCLAD_MCP_URL=...
export GDRIVE_MCP_URL=...
../../scripts/deploy-managed-agent.sh renewal-watcher
```

If signed agreements live in iManage or DocuSign, the team also exports the optional `IMANAGE_MCP_URL` or `DOCUSIGN_MCP_URL` and enables that connector in the manifest. These are the deployment steps for Renewal Watcher in the anthropics/claude-for-legal repository.